The team behind a field-inspection iPad app is drawing its network diagram. They plan to have each tablet prove that it runs the real app, so that no key ships in the bundle. One engineer proposes pointing the app at a different hostname than Anthropic's own and keeping the same keyless sign-in.

That combination does not fit. The keyless method is App Attest, in which an iOS or macOS installation proves to Anthropic that it is a genuine build and receives a short-lived access token. App Attest authentication is available only when the app sends its requests to the Claude API at `api.anthropic.com`.

To use App Attest, the team has the tablets call `api.anthropic.com` directly, through the beta Claude for Foundation Models Swift package. A design that sends the app's requests to any other address cannot use this method.